**Q: How much extra will hedging cost on the Claude API? Does it double the bill?**

Not across the board. With hedged requests, a second attempt starts only at a deadline, and you keep whichever attempt finishes first. Tasks that finish before the deadline cost nothing extra. Each task that reaches the deadline pays for a second attempt, and pays less if you cancel the slower one.

The extra cost therefore grows with the share of tasks that reach the deadline. An early deadline that many tasks pass triggers many second attempts, while a later one triggers fewer. To estimate the cost, count how many of your recorded tasks ran past the deadline you are considering. Hedge only operations that are safe to run twice.